Demo projects pile up fast at a company that sells accounting software, so a sales engineer wrote a script to clear them after each pitch. One removal came back as a 503, and the script couldn't tell whether to wait or give up.

On the Claude Compliance API, a 503 `overloaded_error` whose `error.details.error_code` is `deletion_not_run` can come from two calls:

- `DELETE /v1/compliance/apps/projects/{project_id}` on a project in the new projects experience
- `DELETE /v1/compliance/apps/chats/files/{claude_file_id}` on one of that project's files

The `x-should-retry` response header settles the question. When it is `true`, the script should try again with exponential backoff and be patient, since the condition can last for a while. When it is `false`, the script should stop, because another attempt returns the same response. If the content still needs deleting, the engineer contacts their Anthropic representative with the `request-id` response header.